**How do I actually get Claude Tag to track a project? Is there a dashboard I set it up in?**

You set it up by writing a message. A project-tracking prompt for Claude Tag is an ordinary Slack message that you paste into the project channel, for example:

```text
@Claude where are we on the migration? What's blocked and on whom?
```

Claude then reads the channel history, along with any trackers connected to that channel, and works from those. Its progress and the final result appear in the thread under your message, so the request and the answer sit together in the channel where the project is already discussed.